**If I spread my agents over more vaults, do I get more grant-signing headroom?**

No, because the cap isn't counted per vault. For workload authorization grants (beta, Claude Managed Agents), Anthropic limits how many grants it signs for your organization each minute. A grant is the short-lived JWT that Anthropic exchanges for an MCP access token.

Once the organization exceeds the limit, calls that need a new access token fail until the next minute. A new token is needed the first time an agent uses a credential, when its token nears expiry, or after the server returns a 401. All sessions of one agent share that agent's token for a credential.